**Harmless telemetry errors in a Zoom browser video app**

Some cross-origin (CORS) failures in a browser app built on the Zoom Video SDK for Web have no effect on how the SDK works. These come from telemetry requests being blocked by COOP/COEP headers, the cross-origin opener and embedder policy headers. The Zoom plugin's video-sdk/web skill, a partner-built skill in anthropics/knowledge-work-plugins, identifies this harmless case by its destination: the errors are for requests to `log-external-gateway.zoom.us`.